`high` effort already captures most of the capability gain on Claude Fable 5.2 and Claude Mythos 5.2, which makes it the place to begin. Above it, improvements are uneven and vary by task. Effort controls token spending, and any move away from `high` should rest on an effort sweep, a comparison of levels on your own evals, instead of values carried over from Claude Fable 5.1. Choose `xhigh` for the hardest long-running coding and agentic work once a gain is measured, and `medium` or `low` where quality holds.